**Pre-launch checklist: shipping a Messages API integration that uses Agent Skills**

Agent Skills are modular packages of instructions and resources that Claude uses when relevant. Confirm these four items before release.

**1. The platform is covered.** Agent Skills are stable on the Claude API, Claude Platform on AWS, Claude Models on Google Cloud (Anthropic managed) and Microsoft Foundry. Foundry has two limits: only deployments hosted on Anthropic qualify, and `GET /v1/skills/{skill_id}/versions/{version}/content`, the skill version download endpoint, is not supported there. Remove any call to that endpoint from code that targets Foundry.

**2. The model ID is on the supported list.**

- claude-fable-5-2, claude-mythos-5-2
- claude-fable-5-1, claude-mythos-5-1
- claude-fable-5, claude-mythos-5, claude-mythos-preview
- claude-opus-5-6, claude-sonnet-5-6
- claude-opus-5-5, claude-sonnet-5-5, claude-haiku-5-5
- claude-opus-5, claude-sonnet-5
- claude-opus-4-8, claude-opus-4-7
- claude-opus-4-6, claude-sonnet-4-6
- claude-opus-4-5-20251101, claude-haiku-4-5-20251001

**3. The request has both required parts.** Every Skill appears in `container.skills` with its `type` and its `skill_id`. The code execution tool is included as well, because its container is where the Skills run.

**4. The retention terms are understood.** Agent Skills is a stable feature, but it is not eligible for zero data retention (ZDR). Skill data is kept according to standard policy.